Section 10.7, Clinical Monitoring, in the clinical-trial-protocol skill of Anthropic's `anthropics/life-sciences` repository opens with a monitoring plan. The approach it describes is on-site monitoring, central monitoring or both. How intensive the monitoring should be depends on the risk level, and the skill cites the FDA guidance "Oversight of Clinical Investigations — A Risk-Based Approach to Monitoring" as the basis for that risk-based approach.